**If our session hits its budget on Friday evening, can the workflow run just wait until someone raises it on Monday? Paused means the clock stops, right?**

Don't count on that. In Claude Managed Agents (beta), a dynamic workflow run has a lifetime of 24 hours by default, and a pause might not stop that time from passing. A run that outlives its lifetime ends with `result.error.type: "timeout_error"`, so by Monday it may be over.

The agent can give a run a shorter lifetime, which narrows the window further, and your client code can't set the value. To get a budget-paused run moving again, raise or remove the budget. For a run paused by your interrupt, send a `user.message` asking the agent to resume.